**`MANAGED_AGENTS_MCP_TOKEN`**

`MANAGED_AGENTS_MCP_TOKEN` is the variable from which the Managed Agents MCP server in anthropics/claude-quickstarts reads its bearer token. It replaced `CMA_MCP_TOKEN`, the name used by the old `cma-mcp` version in claude-cookbooks. The value has to be at least 32 characters long; with a shorter one, the example's HTTP server refuses to start.

```
MANAGED_AGENTS_MCP_TOKEN=<token of at least 32 characters>
```